A cropping tool used without a container is the lower-overhead way to support Claude Fable 5.1 on vision work. It returns a chosen region of an image, cropped and enlarged, and it is the option to pick when running a container is too much overhead. The tool helps on complex inputs like dense charts. The full benefit, however, comes from running the model as an agent with a container holding the raw images or videos and basic image-processing libraries.